Having Claude off somewhere usually means that adding it to a channel in Slack won't set that channel up in Claude Tag. One kind of channel can break that pattern, even with read-only mode on. If Claude is unable to confirm that whoever added it is a full member of your organization, setup can go ahead, and the guest policy `restrict` is stored. The exception applies to Slack Connect channels, which are shared with another organization. Such a channel then shows in the channel list of the beta Claude Tag API, available only to Claude Enterprise organizations.